# A pairing session: moving PHP batch code to the beta namespace

Two developers were adapting a script that used Message Batches through the Claude API PHP SDK. A message batch is a group of Messages requests submitted together, with results read afterward. The senior developer opened the existing call:

```php
$batch = $client->messages->batches->create(requests: [
    ['customID' => 'req-1', 'params' => ['model' => 'claude-opus-5-6', 'maxTokens' => 1024, 'messages' => $messages]],
]);
```

**Junior:** We need to pass `betas:`. Is that a rewrite?

**Senior:** It's a small edit. The beta batch interface lives at `$client->beta->messages->batches`, and its names match the ones we already call. It accepts `betas:` in two places: on `create()` and on `resultsStream()`.

**Junior:** I'd like to tidy up while we're here. Where do `model` and `maxTokens` belong?

**Senior:** Right where they are. Every request has its own `params` array beside the ID key, and `model`, `maxTokens` and `messages` sit inside that array.

**Junior:** And how do the later calls know which batch we mean?

**Senior:** `create()` hands back a batch object. Its `id` property, `$batch->id`, is what you give to `retrieve()` when checking progress and to `resultsStream()` when reading output.

**Junior:** I was about to type `results()` for the last step.

**Senior:** That method doesn't exist. `resultsStream()` is the single way to get results, and since the beta namespace mirrors the names, you use it there too and loop over it with `foreach`.

They ended up with this, where `$requests` holds the request arrays and `$betas` holds the beta values the project needs:

```php
$batch = $client->beta->messages->batches->create(requests: $requests, betas: $betas);

// Poll $client->beta->messages->batches->retrieve($batch->id) until processingStatus === 'ended'.

foreach ($client->beta->messages->batches->resultsStream($batch->id, betas: $betas) as $entry) {
    echo $entry->customID, "\n";
}
```